**Screenshots saved by Claude Code's Chrome integration**

Claude Code's Chrome integration, which links Claude Code to your browser via the Claude in Chrome extension, can keep a screenshot as a file when you ask for that:

```text
Take a screenshot of the checkout page and save it to disk
```

Claude writes the image to disk and tells you the file path. The integration requires extension version 1.0.36 or later, a direct Anthropic plan (Pro, Max, Ultra, Team, or Enterprise), and signing in to Claude Code with `/login`.